**`usage` and `latency_s` in hill-climb result rows**

`usage` and `latency_s` are the row fields behind the cost and latency columns in the claude-api skill's `/claude-api hillclimb` eval loop. Rows that lack them point to a bug in the eval runner. The same diagnosis applies to a cost of `$0.00`, a latency of `0.0s`, or a column that failed to move the way the round's change predicts. None of these counts as a result of the experiment.